**Q: Checking my understanding of Anthropic's gl-reconciler agent: it finds the mismatches and explains them, but a person still signs off. Correct?**

Correct. The `gl-reconciler` template in anthropics/financial-services (financial-analysis vertical) finds breaks, meaning mismatches between the general ledger (GL) and a subledger, traces their root cause and routes them for sign-off. The repository states that its agents do not post to a ledger and that every output is staged for human sign-off. Deployed as a Claude Managed Agent, it takes this steering event, the message that directs its session:

```
Reconcile GL vs subledger, trade date <D>, classes: <list>
```

Its leaf workers are reader, critic and resolver, and resolver is the only one with `Write`.